**How do I print the IDs for a Claude Managed Agents session after `terraform apply`?** *First Terraform project, so please spell it out.*

Add `output` blocks to your configuration. The quickstart for the Anthropic Terraform provider (beta) defines two, one for each ID that a session needs:

```hcl
output "agent_id" {
  value = anthropic_beta_agent.assistant.id
}

output "environment_id" {
  value = anthropic_beta_environment.sandbox.id
}
```

Each value reads as resource type, then resource label, then the `id` attribute. `assistant` labels the agent, which bundles the model, system prompt and tools. `sandbox` labels the environment, the isolated cloud container where those tools run. If your resource blocks carry other labels, substitute them in the two references.